Mei writes firmware on her MacBook but builds on a remote Linux box, and she wonders which Google credentials Claude will use when it works on that box. In Claude Desktop on 3P with Google Cloud's Agent Platform, Code sessions over SSH to a Linux or macOS host follow `inferenceVertexCredentialsFile`, the key that points to a service-account JSON file. They use the file at the same place under the user's home folder on the remote host, so Mei puts the file at the matching location in her home folder there. If the file on her MacBook sits outside her home folder, the SSH sessions need a launcher.

When the key is unset, the sessions use the file that this command leaves on the host:

```
gcloud auth application-default login
```